The goal is a sandbox whose code makes none of the Claude API calls marked for moving and whose files and settings hold no API key from another organization. Reaching it starts with locating keys and their calling code, then identifying each key's owning organization and drawing up a list of calls. After that, relocate the calls, delete other organizations' API keys, and repeat the original search as confirmation. These six steps make up the migration for `limited` cloud sandboxes in Claude Managed Agents, which is in beta.